Most jobs for a property manager's maintenance-triage agent, built on Claude Managed Agents, are dripping taps. A few involve a whole building's heating. The developer considered cloning the agent so that one copy works harder.

Effort, the control over how many tokens Claude spends on a response, already covers this. Managed Agents takes a level in two places. The `effort` field on the agent's model object is one, and a session's model override is the other. The developer can put the everyday level on the agent and supply a higher one through the override for heating sessions.

Effort is always on in Managed Agents. When no value is given, a default level applies, and for some models it differs from the Messages API default. Setting the level explicitly avoids depending on which default applies.